**`"type": "tool_definition"` as the value of a block's `tool` object**

`tool_definition` is a `type` for the `tool` object of a `tool_addition` block in the Claude Messages API. It signals that a whole tool follows under the `definition` key, where a `tool_reference` would supply only a name. The block goes in the `content` array of a `role: "system"` message and needs the `inline-tools-2026-09-15` beta header.

```json
{
  "type": "tool_addition",
  "tool": {
    "type": "tool_definition",
    "definition": {
      "name": "db_query",
      "description": "Run a read-only SQL query against the analytics database.",
      "input_schema": {
        "type": "object",
        "properties": { "sql": { "type": "string" } },
        "required": ["sql"]
      }
    }
  }
}
```